Before telling twenty developers that Claude now reviews their work, Rafael, an Owner of a healthcare scheduling vendor's Claude organization, wants proof that the setup he just clicked through is working.

The way to verify Code Review is a test pull request. Rafael opens one in a repository that he added and makes sure it is ready for review. A check run named **Claude Code Review** appears within a few minutes.

One setting changes the test. If he has already set the repository to **Manual (@claude review)**, where reviews run on request, he starts the first review by commenting on the pull request:

```
@claude review
```

Once the review arrives, Rafael can brief his developers on the severity levels, the comment commands, and how to respond to findings.